**GET requests are cheap, right? I plan to fetch my session and its events every second until the workflow run finishes.**

Those reads are rate limited. In Claude Managed Agents, each request from your client to retrieve or list the session, its threads, or their events counts toward the read limit for Managed Agents endpoints. Polling through a long workflow run (an agent-written multi-agent program executing in the background, part of the dynamic workflows beta) uses up that allowance.

Follow the run on the session's event stream instead, and watch for `workflow_run.status_ended`. Listing events still has a use after a dropped connection: a new stream delivers only events emitted after it opened, so list past events then to rebuild the run's state.